Did `v1` really beat the baseline? In a hillclimb eval report (claude-api skill, state schema v2), looking at each variant's own confidence interval, as held in a `SplitScore`, is the less powerful test. Those unpaired intervals include the variation from one case to the next and may overlap despite a clear difference. Subtracting the reference from the variant case by case cancels that between-case variance. The type that stores this comparison, with its own interval and a `significant` flag, is `PairedDelta`.